An Anthropic organization can be created and still be only partly set up in Claude Models on Google Cloud (Anthropic managed). What remains is the organization details form, which an administrator has to complete. You can recognize this state on the Claude page in the Google Cloud console: where you'd expect "Open Claude Console", the button says "Finish Setup".